**Q: What firewall port do I open so Claude can reach the MCP server in our private network?**

None, if you use MCP tunnels. This Claude Platform feature connects Claude to MCP servers inside your private network over an outbound-only connection. The link is made from your network outward, so no inbound ports are open.

For example, an inventory MCP server that is reachable only from inside your network can be made available to Claude through a tunnel while your inbound rules stay as they are. The request to your network team is therefore about permitting an outbound connection, not about exposing the server to incoming traffic.